A pest-control supplier runs a question-and-answer widget on the Claude API. When Claude declines a question, the widget shows a canned apology and the analytics code drops the exchange, because the developer assumed that a declined request costs nothing.

That assumption does not hold: some Claude API refusals are billed. A declined response ends with `stop_reason: "refusal"`, and token counts alone do not reveal how much spend belongs to such responses.

The developer should keep these exchanges in the logs, recording `stop_reason` next to `response.usage` for each request, and work out what share of responses end in a refusal. If the share is meaningful, the cost profile sizes it as its own line item instead of blending it into the average. Since only some refusals are billed, the current documentation on the `refusal` stop reason should be checked before pricing that line.